# Code review: a Claude Code `env` block

A colleague who works in a Perforce workspace proposed this `~/.claude/settings.json`:

```json
{
  "env": {
    "CLAUDE_CODE_OPUS_4_6_FAST_MODE_OVERRIDE": "1",
    "CLAUDE_CODE_OVERLOADED_RETRY_BASE_DELAY_MS": "2s",
    "CLAUDE_CODE_OVERLOADED_RETRY_MAX_DELAY_MS": "10000",
    "CLAUDE_CODE_OTEL_CONTENT_MAX_LENGTH": "200000",
    "CLAUDE_CODE_PERFORCE_MODE": "1"
  }
}
```

**Fast mode override: delete it.** The variable used to pin fast mode to Claude Opus 4.6 in place of the current default. It was removed in v2.1.160 and does nothing now, and Opus 4.6 no longer supports fast mode.

**Base delay: write `"2000"`.** This is the first backoff delay after the API rejects a request with a `529` overloaded error. Only whole milliseconds from 500 to 32000 in plain digits count. `2s` is treated as unset, which leaves the default of 500. Version v2.1.292 or later is required.

**Max delay: out of range.** The backoff ceiling accepts 32000 to 300000, so `10000` is also treated as unset and the default of 32000 applies. The variable needs v2.1.296 or later, and anything above 64000 needs v2.1.323 or later.

**Content length: check the backend.** This limit on content-bearing OpenTelemetry attributes, such as model responses and system prompts, defaults to 61440 UTF-16 code units (v2.1.214 or later). Keep the increase only if the backend takes attribute values over 64 KB.

**Perforce mode: approved.** Perforce clears the owner-write bit on synced files until `p4 edit` opens them. With this set, Edit, Write and NotebookEdit fail on such files with a `p4 edit <file>` hint, so Claude Code can't bypass change tracking.